**My understanding is that Claude Code loads all of MEMORY.md every session, and that I shouldn't touch the file. Right?**

Neither part is correct. The file `~/.claude/projects/<project>/memory/MEMORY.md` is the index for Claude Code's auto memory, the notes Claude saves across sessions. Only its first 200 lines, capped at 25KB, load at session start, and only while auto memory is on. Lines past that limit are not part of the startup load.

The index points to separate topic files that hold the detail. Claude creates `MEMORY.md` and updates it as it works, but you are free to edit it or delete it.